**For an internal runbook, I need the lifecycle of a customer-managed encryption key (CMEK) in Claude. Which transitions are reversible?**

The key is always in one of four states: Not attached, In use (Claude reads and writes your data), Unavailable (requests fail), or Deleted (Anthropic can't recover your data).

Only one pair of transitions goes both ways. Disabling the key or removing Anthropic's access moves it from In use to Unavailable within 1 hour, and re-enabling it or restoring access moves it back to In use.

The others are one-way. Attaching takes the key from Not attached to In use, with no route back. Deleting the key takes it to Deleted from either In use or Unavailable, so a key that is merely disabled can still be lost for good.